**Comparing a Claude Code plugin eval run with a reference transcript**

A plugin author who holds a transcript of a good session can require new eval runs to do no worse than it. The transcript is stored as a `.jsonl` file inside the case directory and referenced through `baseline_file`, and `criteria` states what the comparison is about. Equalling the reference on those criteria is enough to pass, as decided by a judge; beating it is not required. In Claude Code's `claude plugin eval` (v2.1.269 or later), this comparison is the grader with `type: baseline`.

```yaml
graders:
  - name: as-good-as-before
    type: baseline
    baseline_file: good-run.jsonl
    criteria: The summary lists all changed files.
```